**Q: In Zoom RTMS, event 8 means a camera came on. That holds for Contact Center voice calls too, doesn't it?**

It doesn't. Value 8 is `PARTICIPANT_VIDEO_ON` in `RTMS_EVENT_TYPE`, but Zoom Contact Center voice events use a separate enum, `RTMS_ZCC_VOICE_EVENT_TYPE`, where 8 is `CONSUMER_ANSWERED`.

The RTMS reference in the partner-built Zoom plugin for Claude lists its call events as:

- 8 `CONSUMER_ANSWERED` and 9 `CONSUMER_END`: the consumer answered or ended the call.
- 10 `USER_ANSWERED` and 11 `USER_END`: the user or agent answered or ended the call.
- 12 `USER_HOLD` and 13 `USER_UNHOLD`: the user placed the call on hold or resumed it.

Monitoring follows with 14 `MONITOR_STARTED`, 15 `MONITOR_TRANSITIONED` and 16 `MONITOR_ENDED`, and 17 `TAKEOVER_STARTED` marks the start of a takeover.